A financial analyst opens a workbook and sees "Claude is unavailable for this document" in the task pane. He selects a range, copies it, opens a fresh unlabeled workbook, and pastes the numbers into his request to Claude for Excel. Claude answers, and his manager asks why nothing stopped it.

The message came from sensitivity label blocking, an Enterprise plan feature in which an organization chooses Microsoft Purview labels that Claude for Excel, PowerPoint, Word, and Outlook do not work with. In Excel, labels are checked in the open document and in attached files in current Office formats or PDF. Text that a person pastes or types is outside the check in all four add-ins. When the pane says a document is unavailable, the analyst's next step is to use a different document or ask his admin.